"Symptom Bucket" is the fourth step of the Video SDK triage intake in the Zoom plugin for Claude, and it sorts a reported Zoom Video SDK problem into one of five categories:

- join fails
- video not rendering or a black self-view
- audio not starting or audio route changes
- screen share issues
- performance, latency or freezing